**Our router switches between Fable, Mythos, Opus, Sonnet and Haiku. Are all five families usable with customer-paid billing?**

Each family is represented in Linked billing, the beta Claude Platform OAuth feature on the Claude API that charges usage to a customer's own Claude organization. Check your router's exact IDs against the supported ones:

- Fable: `claude-fable-5`, `claude-fable-5-1`, `claude-fable-5-2`
- Mythos: `claude-mythos-preview`, `claude-mythos-5`, `claude-mythos-5-1`, `claude-mythos-5-2`
- Opus: `claude-opus-4-5-20251101`, `claude-opus-4-6`, `claude-opus-4-7`, `claude-opus-4-8`, `claude-opus-5`, `claude-opus-5-5`, `claude-opus-5-6`
- Sonnet: `claude-sonnet-4-6`, `claude-sonnet-5`, `claude-sonnet-5-5`, `claude-sonnet-5-6`
- Haiku: `claude-haiku-4-5-20251001`, `claude-haiku-5-5`

Both 4-numbered and 5-numbered models appear, along with the Mythos preview model. Because the feature is prerelease, its behavior can change during the beta.